**Q: I keep Claude Code on Opus for absolutely everything, since I figure that's the safe choice. Any downside?**

There is one: using Opus for something trivial, such as fixing a typo, wastes compute. In Claude Code, Opus is best kept for four kinds of work: large-scale refactors, complex debugging, architecture decisions, and high-stakes changes.

For most other tasks, including everyday feature work, bug fixes, tests, documentation, and code review, Sonnet is the recommended default. Haiku covers quick questions, formatting, and mechanical edits. Because the `/model` command switches models mid-session, you can work on Sonnet most of the time and reach for Opus when a big refactor or a gnarly bug comes up.